**Decision guide: choosing a construction with the math-olympiad skill's patterns**

The math-olympiad skill (math-olympiad plugin, GitHub repository anthropics/claude-plugins-official) keeps its construction techniques in `known_constructions.md`. This guide matches three kinds of requirement to what that file recommends.

**Does the problem maximize a size under a one-per-row/one-per-column constraint?**
If the quantity is the size of tiles, intervals, independent sets or something similar, the file's "spread vs cluster" pattern says to suspect the symmetric placement. Its reasoning is that symmetry packs the forbidden region into one contiguous band, so only thin slivers remain, while spreading the forbidden positions leaves fat windows. The suggested attempt has three parts: split into √n groups, give each group a residue class mod √n (a remainder on division by √n), and use reverse order inside each group. The result is that every contiguous block of √n rows or columns has forbidden positions spread across all the residue classes.

**Does the problem need n vectors in ℝ^k with any k independent?**
For this or a similar genericity condition, use the "moment curve for distinctness" pattern. Evaluate `(1, t, t², ..., t^{k-1})` at n distinct values of t. Because Vandermonde determinants are nonzero, every choice of k of these vectors is linearly independent.

**Does the problem need matrices instead of vectors?**
Build rank-1 idempotents `A_i = v_i w_i^T`. An idempotent equals its own square, and each `A_i` projects onto `span(v_i)` along a complementary hyperplane. The file says these matrices turn vector genericity into commutator conditions: the commutator `[A_i, A_j]`, which is zero when the two matrices commute, satisfies `[A_i, A_j] = 0` if and only if a specific determinant vanishes.